A Claude Code deployment that logged prompt content through `OTEL_LOG_USER_PROMPTS` started getting the model's response text too after upgrading to 2.1.193 (June 25, 2026). The cause was the fallback of the variable `OTEL_LOG_ASSISTANT_RESPONSES`: left unset, it follows the prompt-logging variable. Setting `OTEL_LOG_ASSISTANT_RESPONSES=0` preserves prompts-only logging, while `OTEL_LOG_ASSISTANT_RESPONSES=1` removes the redaction of responses. The response text travels in an OpenTelemetry log event new in that release, named `claude_code.assistant_response`.